An archivist's screen shows two things at once: the book-digitising agent has reached its spending limit, and a request to reshelve a batch awaits her answer. Which should she handle first?

The budget comes first. In a Claude Managed Agents session created with `async_tools={"type": "enabled"}`, the agent works through scripts that make tool calls. At the budget, the server ends a script that makes another call after its first budget error, and it ends scripts that it had paused because the agent has a lot of unread output. To keep those scripts, raise or remove the budget before any open call on their thread gets a result. For a call that waits on you, such as the reshelving request, that means before you answer it.

One case differs: if only MCP Tasks run on a thread, the server cancels them and ends their scripts.